A user who wants fewer approval prompts while Claude works on designs and slide decks in a task can approve a whole kind of change: creating, saving or uploading a file. The approval reaches all of that user's designs and decks, not just the one in the prompt, but it applies to that task and has further limits. Claude Desktop on third-party (3P) offers it from version 20.3155.0 under the label **Allow for this task**.